**In MGT Quoting, does Claude validate the draft before it gets rated?**

Yes. In the MGT Quoting plugin, which lets licensed agents quote MGT small-business commercial insurance from Claude, validation comes ahead of rating. Claude follows MGT's quoting steps for whichever product you request. It first classifies the business, then asks you only for the details that particular product needs. With those details it creates a draft quote, and it validates that draft before rating takes place. The questions you receive therefore depend on the product you asked to quote.